**Noticing that a `claude -p` run went on past a failed hook**

A Claude Code run started with `claude -p` can continue after a managed hook returns invalid JSON, times out, or can't run at all. To make those cases visible, version 2.1.348 of December 15, 2026 began reporting them. Windows users saw the report only when the output was text and went to a terminal. The place to look for it is stderr, where it was printed as a warning.